**Why boilerplate letters to a funder are costly**

Boilerplate correspondence squanders something a nonprofit holds of real value: its relationship with a program officer at the funder. Generic, templated messages waste that relationship. This is the view of the grant-rfp-writer skill in Anthropic's Small Business plugin, which states it in the guidance it gives Claude on cover letters and funder correspondence.